Do a target's five largest customers bring in more than 30% of its revenue? That question is called critical for acquisition risk, and any data the tools return on top customers or on how concentrated revenue is must be given prominent placement. Of all the customer topics a corporate development profile covers, this one ranks first: the tear-sheet skill in the S&P Global plugin names customer concentration the single most important signal in its Corp Dev customer analysis.